**I read that the WebSocket stream in a Claude Platform MCP tunnel is plaintext. Doesn't that mean the transport provider can read my tool calls?**

It can't, because of inner TLS. MCP tunnels (in research preview) carry a second TLS handshake inside that plaintext WebSocket stream. The handshake is between Anthropic's back end and your proxy, the routing container that runs in your network.

During inner TLS, the proxy presents a server certificate signed by a certificate authority (CA) that you registered on the tunnel. Only you hold the private key, so the transport provider cannot read request payloads or response payloads. What crosses the Cloudflare network inside the WebSocket stream is ciphertext.